People who want to learn how to use AI effectively need educational tools, and Anthropic supplies them through Claude Academy. The company says that the way it approaches teaching and learning itself influenced how Claude Academy was developed. Its reasons for the launch, and that influence, are the subject of the post "Anthropic's approach to teaching and learning AI."